For a while, a developer of a chemistry homework helper on the Claude API pasted a few eval cases, the rubric and some graded transcripts into a strong model and asked where a reasonable person would dispute the label. The test set has since grown to hundreds of items, and that hand-run habit feels too small.

Anthropic's eval health checklist audits large case sets in three tiers. Tier 1 runs programmatic checks over the full set, such as duplicate rate, label balance and schema validity. Tier 2 draws twenty to fifty cases for a close read. The tier-3 auditor is the scaled-up version of what this developer already does: a strong model reviewing cases, rubric and graded transcripts for labels that a reasonable person would dispute. His informal review corresponds to tier 3, so that is the tier to move to.